`-32602` (Invalid params) and `-32603` (Internal error) are the standard JSON-RPC error codes that a server exposing prompt templates SHOULD return for common failures in the Model Context Protocol (MCP), version 2026-07-28. The code `-32602` covers two cases: an invalid prompt name and missing required arguments. The code `-32603` covers internal errors.